An application that needs Claude to keep notes between sessions sends its requests to `/v1/messages` with the `memory` tool. That endpoint belongs to the Messages API on Claude Platform, and the feature is marked Available there. The feature's name is the memory tool: a client-side tool through which Claude creates, reads, updates and deletes files that persist from one session to the next.